Priya maintains an open-source library with forty open issues. She wants to sort them by dragging them around, then have Claude work from her ordering, and retyping issue numbers into the terminal is tedious.

A Claude Code artifact fits. An artifact is a live, interactive web page that Claude Code publishes from a session to a private URL on claude.ai, available on Pro, Max, Ultra, Team, and Enterprise plans. It can serve as a lightweight editor for a decision, provided she asks for an export control that produces text she can paste into the terminal:

```text
Make a triage board artifact with each open issue as a draggable card across Now, Next, Later, and Cut columns. Add a "Copy as prompt" button that gives me the final ordering to paste back here.
```

Priya arranges the cards, selects the button, and pastes the text into Claude Code. Her decision reaches the session instead of staying on the page.